**Sessions that survive credential renewal in Claude Code**

When a server credential expires, two things can put a session at risk: the renewal itself, and a renewal that gives up following a server outage. Claude Code 2.1.288 covered both on October 2, 2026, holding the connection through renewal and keeping sessions in the outage case. The feature whose recovery improved was Remote Control.